Every Claude call in a school timetabling service is made with `client.Messages.New`. Asked to try one more of Anthropic's ready-made tools, the advisor, the Go developer looks for its struct beside `WebSearchTool20260318Param` and expects to add a line to the existing request.

The advisor tool lives elsewhere in the Anthropic Go SDK. Its param is `BetaAdvisorTool20260301Param`, it belongs to the beta namespace, and the request that carries it is made with `client.Beta.Messages.New`. Like other Anthropic-defined tools, the name has a version suffix, here `20260301`, and ends in `Param`; the `Beta` prefix marks the namespace.

For the timetabling service, this means giving the advisor requests a call path on `client.Beta.Messages.New`. Requests that use only non-beta tools, such as `CodeExecutionTool20260521Param`, can stay on `client.Messages.New`.